The day before a rollout to permit reviewers, Grace wants to know whether anything still stands in their way. She owns the organization in Claude for Government and had planned to message colleagues one by one to ask whether Claude works for them.

Two pages in the organization's admin view of the web portal answer this. **Readiness**, under **Settings**, lists what blocks members, covering both required steps and optional items. One optional item is **Assign seat tiers to members**, a seat tier being what decides which models a member can use and how much. Selecting **Open Users** leads to the second page.

**Users**, under **People**, lists every member with their role, seat tier, usage against the five-hour and seven-day limits, and last login.